An `advisor_tool_result` block does not always hold advice. In the Claude API's beta advisor tool, where an executor model consults a more capable advisor model for planning, the block's `content` becomes an error object when a request goes over its allowed number of consultations:

```json
{"type": "advisor_tool_result_error", "error_code": "max_uses_exceeded"}
```

The limit behind that error is counted per request, and it comes from the optional `max_uses` field on the `advisor_20260301` tool definition.